When Claude carries a browser task forward continuously in the Chrome side panel, pausing just for actions that need the person's approval, it is following the mode called "Automatically approve." Claude in Chrome starts in that mode by default whenever the side panel runs as a Claude Cowork session, which is the case on Pro, Max, Ultra, and Team plans, plus Enterprise plans with admin enablement.